**What governs Claude when a Slack guest is present**

A channel with a Slack guest in it falls under `{"type": "restrict"}` when nothing has been configured on the channel, its workspace or the organization's Slack defaults. Once any of those levels stores a guest policy object, the one closest to the channel takes effect. In claude.ai the control reads **How should Claude work in channels with guests**. The Claude Tag API (beta, Claude Enterprise only) calls it `guest_policy`.